# Design note: who controls two analytics switches in Claude Enterprise

Claude Enterprise has two analytics-related switches with different rules about who may use them. Anyone assigning responsibilities should treat them separately.

## Member analytics

The Member analytics toggle determines whether members see the hourly view and usage breakdowns on their own Settings > Usage page. One setting covers the entire organization. Three kinds of people can flip it:

- Owners
- Primary Owners
- Custom roles whose Billing permission is set to "Can manage"

The toggle exists only in Enterprise organizations on usage-based billing. In a Team plan organization or a seat-based Enterprise organization it doesn't appear, whatever role the person holds.

## Analytics API

The Analytics API delivers the dashboard's usage and engagement metrics programmatically, and control over it is narrower. The Primary Owner alone can enable it and create keys. This happens in Organization settings > API, where the Primary Owner turns on Analytics API under APIs, then clicks "+Create key" under Keys and selects the `read:analytics` scope. For Owners and Admins, that page shows no Analytics API entry. Its absence is expected, not a permissions error.

## Consequences for planning

| Task | Can it be handled without the Primary Owner? |
|---|---|
| Show or hide members' usage breakdowns | Yes, by an Owner or a custom role with Billing set to "Can manage" |
| Enable the Analytics API | No |
| Create an Analytics API key | No |

A finance lead with a suitable custom role can manage Member analytics. A reporting project that needs the API should include a request to the Primary Owner among its first steps.